A user-configured MCP server in Claude Code cannot register under either of two reserved names, so it needs a different one. The restriction was put in place before Claude Desktop renamed a pane, and it dates from Claude Code 2.1.205. The two names are "Claude Preview" and, reserved alongside it in that release, "Claude Browser".